**The `resources` array of an MCP skill entry**

`resources` lists the files of a skill that an MCP server serves to Claude. Every file in the skill's folder appears once, `SKILL.md` included, under a `uri` such as `skill://pdf/templates/form.md`. Each item also has a `digest`, written as `sha256:` followed by 64 lowercase hex digits, and a `size` giving the byte count. Don't send `"dynamic"`. Claude uses a file from a loaded skill only when the server listed it and its bytes match.

```json
{
  "uri": "skill://pdf/SKILL.md",
  "digest": "sha256:ee6024f82b2b67a88a67e49b6a8e90d82ce5084f5e5df5cb26c7a3c6d392b3ae",
  "size": 89
}
```